The team behind a code review bot is weighing Claude Opus 5.6 against Claude Sonnet 5.6. One engineer has found Anthropic's in-depth document for the Opus model and keeps searching for a second one devoted to the Sonnet model.

He already has what he needs. Anthropic documents these two models together in the Claude Opus 5.6 and Sonnet 5.6 System Card. A system card is Anthropic's detailed documentation of a Claude model, and this one covers both in a single shared document:

https://www.anthropic.com/document/claude-opus-5-6-sonnet-5-6-system-card

The path includes `/document/` and names both models. For the comparison, the team opens this one link and reads about Claude Opus 5.6 and Claude Sonnet 5.6 there. The Model cards page of the Claude Platform documentation lists it as one entry.